**Side by side: two credentials that outlast a day in Claude in Amazon Bedrock**

Developers who want lasting access to Claude in Amazon Bedrock, the Messages API on the `bedrock-mantle` endpoint, come across two candidates. One is the Bedrock service role. The other is the long-term bearer token, a type of Amazon Bedrock API key. Both are long-lived, but they are meant for very different uses.

| | Bedrock service role | Long-term bearer token |
| --- | --- | --- |
| Standing | Recommended; the most secure long-lived access | Recommended by AWS only for exploration |
| Basis | AWS-managed keys | A token belonging to an IAM user |
| At call time | Bedrock assumes the role for the developer | The token carries its IAM user's permissions |
| IAM setup | An administrator provisions the role and grants `iam:PassRole` on its ARN | The IAM user needs `bedrock-mantle:CallWithBearerToken` and `bedrock-mantle:CreateInference` |

The token's lifetime deserves attention. It stays valid up to its expiration date, and a token that has no such date never expires.

Bearer tokens exist for software that is unable to sign requests with AWS credentials. AWS's advice is to sign with temporary AWS credentials whenever that is possible, which makes a token of any lifetime the fallback. The pair of `bedrock-mantle` permissions in the table is also not special to long-term tokens: the identity behind a short-term token needs the same two.

For a service that must keep calling Claude over a long period, the service role is the fit. The long-term token suits exploration only.